**Which permission does my key need to read Cowork and Claude Code transcripts from Anthropic's Compliance API?**

It needs the `read:compliance_user_data` scope, and the key must be a Compliance Access Key. That combination is the one already used by the Compliance API's chat, file, and project endpoints. If your Claude Enterprise organization calls those today, the session endpoints work with what you have: no new key, no extra scope, no setting to switch on, and no client update. Don't substitute an Admin API key (`sk-ant-admin01-...`), because the session endpoints answer those calls with 403 Forbidden. The endpoints are available only to Claude Enterprise organizations.